**Troubleshooting `previous_message_not_found`**

`previous_message_not_found` comes back from Claude API cache diagnostics, the opt-in server-side comparison of consecutive requests on platforms that have it, and it means no comparison was made. Three typical causes are worth checking:

1. The previous request was sent without the `diagnostics` object.
2. The previous request ran in another workspace.
3. The previous request is too old.

The first cause is avoided by including `diagnostics` on every request, beginning with `previous_message_id: null` on the opening one.